**Q: My understanding is that if our playbook says nothing about a particular one-way NDA situation, the nda-review skill falls back to YELLOW. Have I got that right?**

You have. In Anthropic's commercial-legal plugin, the nda-review skill runs a short questionnaire when an NDA has only one disclosing party. Claude is told to combine the answers with the team's playbook position, kept in `~/.claude/plugins/config/claude-for-legal/commercial-legal/CLAUDE.md`, to choose GREEN (route to signature), YELLOW (a lawyer reviews specific items) or RED (stop and talk to legal). If that file takes no position on the fact pattern, the instruction is to flag YELLOW and surface the questionnaire answers for the approver.